**Leaked MCP tunnel token, but our tunnel's page in claude.ai has no "Connect tokens" section. Where do I start?**

Start with the response for a research preview tunnel. In Claude Enterprise, this is the first case to check before choosing how to respond to a leaked MCP tunnel credential. Look at the tunnel's page, opened from **Organization settings > Tunnels**, for any of these signs:

* A **Beta** badge
* A **Beta token**
* No **Connect tokens** section

Any one of the three sends you to the research preview tunnel response, and your page matches the third. Only when none of them applies do you move to the next check, which is whether the exposure is broad enough to need the compromise response.